A merchant may need "vestiaire" to appear as "wardrobe" every time in English, or want brand and product names left untouched across all languages. The same merchant might also want to write an instruction in plain language, like "Adapt shoe size conventions for the German market" or "Translate in a modern, accessible tone for urban 20–40 year-olds." Forced terms, excluded names and free-form instructions are all available in the glossary of Reversia, the Claude-based translation platform for Shopify stores.